**Which skills in Anthropic's Small Business plugin use the owner's voice profile?**

Eleven skills read the shared `voice-profile.md` file, which describes how the business owner writes. Each one produces text in the owner's name:

- `outreach-composer`: prospect outreach and follow-up sequences
- `speed-to-lead`: instant replies to inbound inquiries
- `invoice-chase`: overdue-invoice reminders
- `review-reputation`: public review responses and win-back offers
- `inbox-manager`: email replies and drafts
- `social-content-engine`: post captions and copy
- `ticket-deflector`: customer service replies
- `hiring-screener`: candidate responses and rejections
- `grant-rfp-writer`: cover letters and application prose
- `inventory-planner`: vendor emails and PO cover notes
- `lead-triage`: follow-up drafts

The plugin is published in the knowledge-work-plugins GitHub repository.